**Decision guide: does this item go on an outpatient claim?**

These questions follow the rules of the icd10-cm-skill, the ICD-10-CM diagnosis-coding skill in Anthropic's Claude for Healthcare plugin. The first-listed diagnosis is the code for the reason for the visit.

**Is the visit itself for aftercare, screening or follow-up?** If so, the Z-code is the first-listed diagnosis. Examples are orthopedic aftercare or hardware removal (Z47.x), suture removal (Z48.02) and a scheduled wellness exam (Z00.0x). The wellness codes belong only on an actual scheduled physical and stay off a problem-focused visit.

**Is the item a symptom?** Code it, first-listed, when the patient came in for it and the visit ends without an established diagnosis, as with low back pain (M54.5x) or joint pain (M25.5xx). The skill calls this the only time a symptom is coded. Headache with a coded neck injury, dizziness with coded vertigo and fatigue with coded anemia are part of those diagnoses and never get a separate code.

**Is the diagnosis uncertain?** "Probable", "suspected" and "rule out" diagnoses are never coded in outpatient coding. The presenting symptom is coded instead.

**Is the condition only history?** If it was not treated at this visit, leave it off.

**Is it a status, lifestyle or counseling item?** Nicotine dependence (F17.x), alcohol use (F10.x), long-term medication (Z79.x), device or stent status (Z95.x) and counseling (Z71.x) stay off unless the item is a substantial focus of the visit. A passing mention or routine social-history line does not qualify.

**Does it describe how an injury happened?** These external-cause codes (V00–Y99) rarely appear on outpatient claims, and the skill says most payers don't require them because the injury code carries the claim. Add them only when the setting or payer specifically requires external-cause reporting.